**Q: So mouse actions in the browser-use-demo can take an element reference or a coordinate, my choice? And which ones are there?**

Correct. In the browser-use-demo from Anthropic's claude-quickstarts repository, the mouse actions shared with computer use accept either a `ref` (an element reference) or a `coordinate`. Five of them are clicks: `left_click`, `right_click`, `middle_click`, `double_click` and `triple_click`. The `hover` action moves the cursor without clicking, which is useful for tooltips and dropdowns. For dragging, `left_click_drag` goes from `start_coordinate` to `coordinate`. Fine-grained mouse control comes from `left_mouse_down` and `left_mouse_up`. These actions work similarly to their computer use counterparts, and the key difference is the option of targeting by `ref`.